# Decision guide: what to do after a `session.error` in Claude Managed Agents

A `session.error` event, returned by the Claude API's beta List Events endpoint (`GET /v1/sessions/{session_id}/events`), means a problem occurred while the session was executing. Its `error` object takes one of 20 variants. Variants such as `unknown_error` and `model_overloaded_error` have a `type`, a human-readable `message` and a `retry_status` object. The `type` inside `retry_status` tells the client what to do next.

| `retry_status.type` | What it means | Client's move |
|---|---|---|
| `retrying` | The server is retrying automatically | Wait |
| `exhausted` | The turn is dead | A new prompt may be sent |
| `terminal` | The session will transition to `terminated` | Treat the session as ending |

**If it is `retrying`,** expect possible repeats. The same error type can fire again with `retrying`, and then once with `exhausted` when the retry budget runs out.

**If it is `exhausted`,** the session returns to idle and the client may send a new prompt. User messages that the agent has not read yet are not dropped; they stay queued for a later turn. Two conditions change the picture:

- With `async_tools` enabled, the session can remain `running` with no time limit. A new prompt can be sent before the session goes idle, but doing so can end open tool calls.
- When a tool call still waits on the client, the session can go idle with `requires_action`.

**If it is `terminal`,** the session has hit a terminal error and will move to the `terminated` state.